**SDK thread helper: messages dropped on early failure**

The SDK's thread helper for message threads (a Claude Messages API beta, header `message-threads-2026-08-12`, that keeps a conversation server-side) does not retain input from a call that fails before a response starts. An API error counts as such a failure. The helper drops the messages you gave to that call, so your code must send them again, including any async tool result among them.